A data-pipeline vendor has an agent on Claude Opus 4.7 that converts customers' old ETL scripts. The developer wants it to work harder on long conversions, and also to know how many tokens it has left so it can wrap up cleanly. He wonders whether these need the same opt-in.

They are two separate controls, both added on Claude Opus 4.7 on April 16, 2026:

| Control | What it does | Beta header |
|---|---|---|
| `xhigh` effort level | Sits between `high` and `max`, tuned for long-running agentic and coding tasks | None |
| Task budgets (beta) | Gives an advisory token budget for a full agentic loop | `task-budgets-2026-03-13` |

The developer can choose `xhigh` without adding any header. Requests that set a task budget must include `task-budgets-2026-03-13`. The budget is advisory: Claude Opus 4.7 sees a countdown and uses it to prioritize its work.